**Q: I'm building a transcript viewer on the TypeScript Agent SDK, and what my foreground subagents say and think never shows up in the stream. How do I get it?**

By default, Claude Code omits the text and thinking blocks of a subagent that runs in the foreground. Set `forwardSubagentText: true` in the `query()` options (the default is `false`) to receive them:

```typescript
import { query } from "@anthropic-ai/claude-agent-sdk";

for await (const message of query({
  prompt: "Delegate the audit to a subagent",
  options: { forwardSubagentText: true },
})) {
  console.log(message);
}
```

The blocks arrive as assistant and user messages with `parent_tool_use_id` set, which lets your viewer render a nested transcript. Nested subagents and skills with `context: fork` each have their own Claude Code version requirement, so confirm your version before relying on those cases.